Amara runs a travel desk assistant that reads two kinds of pages: a departures board that changes by the minute, and city guides that rarely change. A customer types "check it again, I need the current status," and Amara considers always skipping stored copies.

The web fetch tool in the beta Messages API handles this through `use_cache`, an optional boolean on the `web_fetch_20260309` and `web_fetch_20260318` versions. It controls whether cached content is used. Setting it to `false` bypasses the cache and fetches fresh content.

Turning it off everywhere is the wrong move. `use_cache` should be `false` only when the user explicitly requests fresh content or when the source changes rapidly. The departures board and this customer's request both qualify, while routine reads of city guides do not.

```json
{"type": "web_fetch_20260318", "name": "web_fetch", "use_cache": false}
```